A trade reporter profiling Rakuten has notes on its AI agents in engineering, product, sales, marketing and finance. Her editor asks what all of it is ultimately for. Yusuke Kaji, General Manager of AI for Business at Rakuten, answered that when Anthropic asked him, in a Q&A about Claude Managed Agents, what end state the company is building toward. "Our end state is simple: Rakuten becomes an entity that lowers the cost of innovation so we can accelerate our contribution to society."

The reporter should attribute this to Kaji as a goal that Rakuten is working toward, since he described it as a destination and did not claim to have reached it. His reasoning was an analogy: the modern corporation, he argued, was invented to reduce the cost of coordination, and Rakuten believes AI agents will reduce the cost of innovation in the same way.